Anthropic's guide "Using LLMs to secure source code" advises simplifying generated security patches that turn out too invasive. Its reasoning is that minimal patches are easier to review and less likely to introduce new bugs. The suggested prompt asks for the smallest change that fixes the root cause, with three exclusions stated in the guide's words: "no refactoring, no drive-by cleanups, no reformatting."